**Q: I gave Claude Code's sandbox read access to my AWS credentials, but my SSO profile still fails. What am I missing?**

AWS profiles that assume a role or use SSO need write access as well as the `sandbox.filesystem.allowRead` entry. Create `~/.aws/cli/cache` and add it to `sandbox.filesystem.allowWrite`. For SSO, add `~/.aws/sso/cache` too, so the list contains:

```json
["~/.aws/cli/cache", "~/.aws/sso/cache"]
```

A profile that assumes a role without SSO needs only the first path.

This weakens Claude Code's Bash sandbox in two ways. Any sandboxed command can replace the cached credentials, and it can leave a symlink there that later makes `aws` write a file outside the sandbox.